**Troubleshooting: step-by-step instructions from Claude come back as dense paragraphs**

**What you see.** A help-desk bot on the Claude API explains a ten-step printer setup in unbroken paragraphs. Users lose their place, and a numbered list would clearly serve them better.

**Likely cause.** The system prompt includes a detailed rule set against Markdown, with a passage like this one:

```text
DO NOT use ordered lists (1. ...) or unordered lists (*) unless: a) you're presenting
truly discrete items where a list format is the best option, or b) the user explicitly
requests a list or ranking
```

This passage belongs to a longer prompt, placed in `<avoid_excessive_markdown_and_bullet_points>` tags, that asks for long-form content in flowing prose. The same prompt steers away from bold and italics and saves Markdown chiefly for inline code, code blocks and simple headings at the ## and ### levels. Explicit guidance of this kind is a valid way to gain control over formatting. Its known risk is that, depending on the model, this much strictness can suppress structure the material requires.

**Fix on Claude Sonnet 5.6.** This model adheres very closely to formatting instructions. When lists are wanted in its output, delete the rules that forbid them.

**Fix on Claude Fable 5.1.** Formatting from this model is already sparing without any such prompt. Either drop the whole block or put a shorter formatting rule in its place.

**On other models.** The effect of the strict block varies by model, so read some responses to content that has natural structure, such as setup steps, before deciding to keep it.